A Claude API call that runs long can fail or time out before Anthropic's response arrives, because certain networks might close a connection that sits idle, after a delay that varies. A large `max_tokens` value is therefore best avoided on a request that is neither streamed nor batched. For lengthy work, especially beyond 10 minutes, consider the streaming Messages API or the Message Batches API.